The backend of a karaoke-night planner runs on `asyncio`. Its author opens Claude API responses with `.with_streaming_response` from the Anthropic Python SDK, which leaves the body unread until asked, and she keeps guessing which calls need `await`.

The reading methods fall into three groups:

- The entire body: `.read()`, `.text()`, `.json()`
- Piece by piece: `.iter_bytes()`, `.iter_text()`, `.iter_lines()`
- The object that the method normally returns: `.parse()`

With the async client, the block opens with `async with`. The three `iter_` methods are looped over with `async for`, and the other four are awaited.

```python
import asyncio
from anthropic import AsyncAnthropic

client = AsyncAnthropic()


async def main() -> None:
    async with client.messages.with_streaming_response.create(
        max_tokens=1024,
        messages=[{"role": "user", "content": "Suggest five duets."}],
        model="claude-opus-5-6",
    ) as response:
        async for text in response.iter_text():
            print(text)


asyncio.run(main())
```

To get the message object, she would replace the loop with `message = await response.parse()`.